`reg-gap-analysis`, a skill in the AI Governance plugin of Anthropic's claude-for-legal repository, ends its remediation plan with two lists beyond the fix tables. Accepted gaps, meaning risk accepted and not being fixed, must each come with a documented rationale and a record of who accepted the risk. The skill's reasoning is that "Documenting accepted risk is better governance than leaving it unaddressed silently." The Already compliant list holds requirements whose gap was rated None and gives context for the legal or executive summary of where the company stands.